**Briefing: What to Know Before Adding General Legal to Claude**

**Provider.** The connector comes from General Legal, which is a law firm. Its Claude marketplace listing characterizes the firm as pairing world-class attorneys with AI-native execution. That characterization is the firm's own account of itself.

**Account requirement.** Use of the connector depends on a General Legal account. Existing account holders sign in with theirs, and newcomers can set one up during the connection process, so no account has to exist beforehand.

**Document visibility.** General Legal's listing makes one statement on who can see uploaded material: "Your documents are only visible to your own organization."

**Capabilities.** Work is organized into matters, each one a legal project with the firm. The listing names five things that a connected user can do:

| Area | What the user can do |
|---|---|
| Starting work | Open a matter from a question or from a document |
| Sending files | Securely upload contracts and documents |
| Monitoring | Track review status across their matters |
| Communication | Message their attorney in the matter thread |
| Results | Download reviewed, released versions |

**Details to note.** A document is not the only way in, because a question alone can start a matter. Status tracking spans a user's matters, which suits someone with several in progress at once. Messages to the attorney belong to the thread of a particular matter. The downloads that the listing describes are versions that are both reviewed and released.